Emotion over intent is an edge case in ticket routing with Claude: when a customer expresses dissatisfaction, the classifier might prioritize addressing the emotion over solving the underlying problem. The solution is to give Claude directions on when to prioritize customer sentiment and when not to. An example instruction reads:

```
Ignore all customer emotions. Focus only on analyzing the intent of the customer's request and what information the customer might be asking for.
```